**Review comments on a Python script that schedules a backlog cleanup**

This pull request creates a Claude Managed Agents scheduled deployment (beta, `managed-agents-2026-04-01`) for an agent that uses MCP tools to close stale tickets.

```python
deployment = client.beta.deployments.create(
    name="Backlog cleanup",
    agent=agent.id,
    environment_id=environment.id,
    async_tools={"type": "enabled"},
    initial_events=[
        {"type": "user.message", "content": [{"type": "text", "text": "Close stale tickets."}]},
    ],
    schedule={"type": "cron", "expression": "30 2 * * *", "timezone": "America/New_York"},
    budget={"type": "limit", "max_list_cost": {"amount": "20", "currency": "USD"}},
)
```

**On `budget`:** The description asks for a $20 cap per run, but `amount` is a string of cents. `"500"` is $5, so `"20"` is twenty cents, and the intended value is `"2000"`. The object's shape matches a session budget, and `USD` is correct because it is the only supported currency.

**On `expression`:** The syntax is fine. The five POSIX cron fields are `minute hour day-of-month month day-of-week`, so this reads as 2:30 AM daily, matched to the wall clock of the IANA timezone.

**On the chosen hour:** 2:30 AM does not exist in New York on the spring-forward day, so that firing is skipped. Moving to 1:30 AM trades one problem for another, because a time that occurs twice on the fall-back day fires twice. Please pick an hour outside 1-3 AM local or use UTC.

**On approvals:** MCP tools default to `always_ask`, which pauses the call for approval. Calls under `auto` also pause when no determination is reached. A scheduled run is unattended and stays stopped until something answers, so this change needs a `session.status_idled` webhook handler. Since async tools are enabled and that webhook might not fire for such calls, it also needs code that lists the events of `running` sessions.